A backend programmer's note-taking service needs only the opening agenda of each team meeting. Once it has finished processing, the live feed from Zoom stays open until an outside stop event finally arrives, and he wants his server to hang up on its own.

For Zoom RTMS, the Zoom plugin's troubleshooting guide (a partner-built plugin in Anthropic's knowledge-work-plugins repository) points to a new graceful-close control message, `STREAM_CLOSE_REQ`. It is sent on the signaling socket, with `msg_type: 21` and the ID of the stream to end:

```javascript
signalingWs.send(JSON.stringify({
  msg_type: 21, // STREAM_CLOSE_REQ
  rtms_stream_id: streamId
}));
```

When `STREAM_CLOSE_RESP` comes back, his app treats it as acknowledgement of the request and then continues with its own local cleanup, without waiting for external stop events.